**Decision Guide: Choosing a Claude Code Plugin Layout by Size**

The plugin-structure skill in the plugin-dev plugin (anthropics/claude-plugins-official) ties several of its organization patterns to rough counts. These questions follow its recommendations.

**How many hooks does the plugin have?** Hooks are what Claude Code calls when an event such as `PreToolUse` or `Stop` occurs.

- With 5-10 hooks total, simple logic and a wish for centralized configuration, use the monolithic pattern. One `hooks/hooks.json` holds every definition under event keys such as `"PreToolUse"`, `"PostToolUse"`, `"Stop"` and `"SessionStart"`, and the scripts sit in `hooks/scripts/`.
- With 10+ hooks, complex hook configurations, or different teams owning different events, use event-based organization with one file per event type. A build script must merge those files, since Claude Code doesn't support file references.

**How many scripts are there, and how do they differ?**

- A simple plugin with 5-10 scripts, all related, can keep them in a flat `scripts/` directory.
- With 10+ scripts, clear categories or reusable utilities, group them by purpose into folders such as `build/`, `test/`, `deploy/` and `utils/`.
- Where scripts span several languages, need different runtimes or carry language-specific dependencies, group them by language into folders such as `bash/`, `python/` and `javascript/`.

**How large is the whole plugin?** For large plugins (100+ files), multiple developers and a clear separation of concerns, the skill recommends layered architecture. In that design, `commands/` is the user interface layer, `agents/` is the orchestration layer and `skills/` is the knowledge layer. A `lib/` directory is divided into `core/` for core business logic, `integrations/` for external services and `utils/` for helper functions.